**Q: First time using the Anthropic Python SDK for this. How do I write one function that serves both the first call and the discounted retry?**

Make the token optional. Fallback credit (Messages API, beta) returns a token on a refusal that cheapens a retry on a permitted fallback model within 5 minutes:

```python
client = anthropic.Anthropic()
messages = [{"role": "user", "content": "How do I prevent buffer overflows in C?"}]

def send(model, messages, token=None):
    return client.beta.messages.create(
        model=model,
        max_tokens=1024,
        cache_control={"type": "ephemeral"},
        messages=messages,
        fallback_credit_token=token or anthropic.omit,
        betas=["fallback-credit-2026-07-01"],
    )

response = send("claude-opus-5-5", messages)
details = response.stop_details
if details and details.type == "refusal":
    token = details.fallback_credit_token
    response = send("claude-opus-4-8", messages, token)
```

The condition confirms that `stop_details` exists and that its `type` is `"refusal"`. Identical messages then move from `claude-opus-5-5` to `claude-opus-4-8`. Some refusals have no token, and a tokenless retry can run and bill server tools again.